**Q: What does "setup" consist of in a Claude Managed Agents integration? I pictured clicking around or writing create calls.**

It is definition files plus one command. You write the agent and environment as version-controlled files, sync them with `ant apply` (`ant` CLI 2.18.0 or newer), and their IDs land in `claude-lock.json`.

```sh
ant apply --dry-run -v agents/<name>.md environments/<name>.yaml
ant apply agents/<name>.md environments/<name>.yaml
```

The first command prints the plan and changes nothing; the second asks, then creates. Name the files explicitly, never `.` or a directory, which also creates anything else that looks like a resource. Keep `claude-lock.json` beside the files, because without it the next apply creates duplicates. When reusing an existing environment, write no environment file and use its `env_...` ID.